**Q: How much activity history should we keep for Claude Platform on AWS? And does switching on CloudTrail let AWS or Anthropic read more of our content?**

Anthropic recommends logging your activity on at least a 30-day rolling basis. A window of that length helps you understand usage patterns and investigate issues when they come up. Thirty days is the suggested minimum, so a longer window also fits the recommendation.

On your second question, the answer is no. AWS CloudTrail is something you configure inside your own AWS account. Turning logging on for Claude Platform on AWS doesn't give AWS or Anthropic access to your content beyond what is necessary for billing and for operating the service.